**Questions and answers about the parts of the Seo Pop plugin**

*What is Seo Pop, and where is it listed?*
Seo Pop is a plugin for SEO (search engine optimization) and AI search work. It appears in the Claude marketplace at claude.com/marketplace/plugins/seo-pop, where the page carries an "Add to Claude" link.

*Is it limited to a single website?*
No. The marketplace page describes it as being "for one site or many."

*What comes with the plugin?*
It includes two things: a connector and a skill. The connector shares the plugin's name, Seo Pop, and the skill is named seo-pop.

*What does the connector link to?*
The Seo Pop connector connects to seopop.io.

*When is the seo-pop skill meant to be used?*
Its description begins, "Use when the user asks about a website's SEO or AI search presence." The trigger is therefore a user's question on one of those two subjects. The description then gives the topics it has in mind, among them site audits, keywords, backlinks, competitors, Google rankings, content briefs, and brand mentions in ChatGPT, Gemini and Perplexity.

*What would such a question look like?*
A user who asks how a website ranks on Google is asking about Google rankings, and a user who asks whether Perplexity mentions a brand is asking about brand mentions. Both topics are named in the seo-pop skill's description.